A customer is halfway through configuring a kitchen order in a retailer's chat assistant when a deploy changes the system prompt. The next call to Claude Opus 5.6 fails with a 400 error saying a block `is bound to a different conversation`. The developer needs this one chat to continue.

The thinking blocks in the history failed the Claude API's prefix check, because `system` changed after Claude produced them. To recover, send the beta header `thinking-binding-controls-2026-08-01` and set `thinking.block_binding.prefix_mismatch_behavior` to `"drop_block"` on that conversation's later requests:

```json
"thinking": {
  "type": "adaptive",
  "block_binding": {"prefix_mismatch_behavior": "drop_block"}
}
```

The API removes the invalid blocks and the request succeeds. Those dropped blocks aren't billed, yet dropping them can still cost more. For that reason the setting belongs on the conversation that failed, and it shouldn't be sent on all conversations to hide errors.